# Worked Example: Finding Funders with Claude's Candid Connector

A program director at a youth tutoring nonprofit wants a list of possible funders. She has a paid Claude plan and decides to use the Candid connector, a beta feature that gives Claude access to Candid's data on nonprofits and foundations.

**Step 1: Enable the connector.** As an individual user, she opens Settings > Connectors, chooses Browse connectors, finds and selects Candid, and follows the instructions to enable it.

**Step 2: Ask for funders.** She writes:

> Find foundations in California that fund youth education programs.

Claude runs a search with a location filter and a subject filter. The matching foundations come back with links to their Candid profiles, their mission focus and details of their transparency seals.

**Step 3: Read the seals.** A Candid seal of transparency indicates what kind of information an organization's level covers:

| Seal | Information |
|---|---|
| Platinum | The most comprehensive information, including impact metrics |
| Gold | Detailed financials and demographics |
| Silver | Program information and organizational details |
| Bronze | Basic core organization information |

Because she is interested in impact metrics, she stacks a third filter onto location and subject and asks for the foundations with Platinum seals. Combining several filters in this way improves results.

**Step 4: Follow up.** She continues with "Tell me more about [organization name]," naming one foundation from the list, and then asks "Are there similar organizations in other states?" The connector automatically identifies organization names that appear in the conversation and links them to their official Candid profiles, so the foundation she names is tied to its profile without a separate request.